Some Claude API refusals come with no credit token, even with a fallback credit beta sent. Batch requests get none, and neither do requests that enable `resumption` or run on an unsupported model. The token is also withheld when the refusal follows a tool call that didn't match your schema, when its category's extra conditions are unmet, or when there was neither a cache read nor output that another model can continue. Any one of these leaves two fields `null`: `fallback_has_prefill_claim` and `stop_details.fallback_credit_token`.